# Troubleshooting clarifying questions in the Claude Agent SDK

These entries cover `AskUserQuestion`, the tool Claude uses to ask multiple-choice questions. Apps receive it through `canUseTool` in TypeScript or `can_use_tool` in Python.

**No option has a `preview` field (TypeScript).**
Previews are opt-in. Until `toolConfig.askUserQuestion.previewFormat` is set in the query options, none are generated and the field does not exist. Set it to `"markdown"` or `"html"` to receive mockups that can be displayed next to the labels.

**Some options have previews and others do not (TypeScript).**
This is expected. A preview accompanies choices that benefit from visual comparison and is skipped for things like yes/no confirmations. Treat `preview` as possibly `undefined`.

**One question needs HTML and another needs Markdown (TypeScript).**
`previewFormat` covers all questions in the session, so build the interface around a single format.

**The user's selections do not reach Claude.**
Check whether the reply sets `response`. That optional field is for a freeform message typed in place of answering, and it causes Claude to see "The user responded: …" without the individual answers. Use it only if the interface lets people dismiss the question card and write something general.

**A Python app must run on an SDK older than 0.2.140.**
The usual setup streams the prompt from an async generator:

```python
async def prompt_stream():
    yield {"type": "user", "message": {"role": "user", "content": "..."}}

options = ClaudeAgentOptions(can_use_tool=can_use_tool)
```

It then iterates over `query(prompt=prompt_stream(), options=options)` and prints `message.result` for a `ResultMessage` whose `subtype` is `"success"`. Versions before 0.2.140 need one addition: a `PreToolUse` hook returning `{"continue_": True}`, so the input stream stays open for the callback.